**Q: Finance wants our Claude Code costs split by cost code. The spend report I found goes by user and model. Is there any other way to slice it?**

There is, provided you're on an eligible Claude Enterprise plan. The feature is project tags, which let you see spend by cost code. The Claude Help Center covers it in an article titled "Track spend by cost code with project tags."

Eligibility matters here: the option is for eligible Enterprise plans, so confirm that yours qualifies before promising finance this view. The spend report in org analytics remains the place on Teams and Enterprise plans for estimated spend per user and per model.